Claude Mythos Preview (`claude-mythos-preview`) is the one entry that separates the Claude API's programmatic tool calling list from the list shared by Claude Models on Google Cloud (Anthropic managed) and Microsoft Foundry (hosted on Anthropic). Programmatic tool calling lets a model call your tools from code in a code execution container. The Claude API lists Mythos Preview for it in the Messages API, and those two platforms do not. Claude Platform on AWS also leaves it off.